Dmitri likes tidy projects. While packaging an expense tool for Claude, he saw a hidden folder in the layout and moved all his files into it to keep the root clean: the instructions, the server settings, and the readme.

That layout is wrong for a Claude plugin. The plugin's manifest, the JSON file that holds its name, version, and description, is `.claude-plugin/plugin.json` inside the plugin folder. Only the manifest goes inside `.claude-plugin/`. Everything else belongs at the plugin's top level, so Dmitri moves his files back out:

```text
expense-reports/.claude-plugin/plugin.json
expense-reports/skills/file-expense/SKILL.md
expense-reports/.mcp.json
expense-reports/README.md
```

Here `skills/` holds the skill that tells Claude how to file an expense, `.mcp.json` references his remote MCP server, and `README.md` describes the plugin. All three sit beside `.claude-plugin/`, not inside it.